`AnthropicVertex` is the SDK client for Claude on Google Vertex AI, now called Claude Models on Google Cloud (Google managed). It is the wrong client for Claude Models on Google Cloud (Anthropic managed), which Anthropic operates and which has its own beta clients with `GoogleCloud` in the name, such as `AnthropicGoogleCloud`. The Anthropic managed platform should be treated as the Claude API, and Vertex AI's feature limits don't apply to it. It does have documented exceptions of its own: among them, there are no API keys, no MCP tunnels, and most of the Admin API is missing.